# Code review: moving a service to the Anthropic Go SDK v2

The pull request upgrades a Claude API service to Go SDK v2, which uses API version `2026-10-21`. Its client setup is unchanged from v1:

```go
client := anthropic.NewClient(
	option.WithAPIKey(apiKey),
	option.WithProfile("work"),
)
```

**Blocking: two credentials.** Under v1 this sent the API key and logged a warning. Under v2 a client may take only one of `option.WithAPIKey`, `option.WithAuthToken`, `option.WithConfig`, `option.WithProfile` and `option.WithFederationTokenProvider`. Startup won't reveal the mistake, since `NewClient` returns no error; all of the client's requests fail instead. To keep the v1 outcome, write:

```go
client := anthropic.NewClient(option.WithAPIKey(apiKey))
```

**Blocking: defaults passed by hand.** The background worker's setup calls `anthropic.DefaultClientOptions()` and hands the result to `NewClient` together with its own `option.WithAuthToken`. Please remove that call. `NewClient` applies those defaults itself, and a credential that they find in the environment is counted as explicitly passed when you supply them again. On a machine with `ANTHROPIC_API_KEY` set, the worker would be passing two.

**Minor: deprecated option.** The admin tool uses `option.WithConfigQuiet`, which existed to silence the v1 warning. That warning has been removed, so the option is deprecated and behaves like `option.WithConfig`. Switch to the latter.

**Check before deploying.** v1 read `ANTHROPIC_CUSTOM_HEADERS` and `ANTHROPIC_WEBHOOK_SIGNING_KEY` only if no credential existed in the environment or in a profile on disk. In v2 they affect all clients built by `anthropic.NewClient`. Look for leftover values in the deployment environment that v1 was skipping.